A computer science lecturer is preparing a class on how established makers of programming tools have added AI to their products, and she wants one real company to use as an example. JetBrains fits her purpose. Anthropic's customer case study describes it as a medium-sized software company based in Europe and a leader in integrated development environments (IDEs), the applications in which programmers write their code. According to the case study, JetBrains uses Claude for its AI-enhanced development tools, and it reaches Claude through Amazon Bedrock, the fully managed service from Amazon Web Services (AWS). Those tools include Junie, JetBrains' AI coding agent. The lecturer can tell her students that the stated aim of the arrangement is to help programmers code faster, more accurately, and with greater enjoyment.